A developer building a furniture marketplace app asks Claude to draw a box around each chair in a seller's photo. Claude answers with pixel numbers, but her charting library puts zero at the bottom left, and every box lands upside down.

The numbers follow a fixed convention on the Claude API. Pixel coordinates that Claude returns, whether bounding boxes, click points or positions of UI elements, have their origin at the top left corner of the image. Her drawing code has to measure y downward from the top edge.

She also needs to know which image those numbers describe. They are positions in the image Claude processes, meaning the submitted photo after any resize. When the photo was shrunk on the way in, the coordinates belong to the smaller version and not to the file the seller uploaded.